Two IDs identify what gets changed when a workspace is removed from a telemetry destination's list in the Claude API, and both travel in the URL path as strings. An ID beginning with `tdst_` names the destination and goes in `destination_id`. An ID beginning with `wrkspc_` names the workspace being removed and goes in `workspace_id`. The Remove a Telemetry Destination Workspace route places them in this order: `DELETE /v1/organizations/telemetry_destinations/{destination_id}/workspaces/{workspace_id}`.